**Q: Our OIDC discovery document is internal-only, though the key set itself is on a public URL. I figured Anthropic always has to reach the issuer URL, so is Workload Identity Federation off the table?**

No, the `explicit_url` mode covers this case. Set the federation issuer's `jwks` field like this:

```json
{ "type": "explicit_url", "url": "https://..." }
```

Anthropic then fetches the JWKS, the public keys that verify your JWT signatures, straight from `url`. It never connects to `issuer_url` in this mode and uses it only for a string comparison with the JWT's `iss` claim. Choose `explicit_url` for Claude Platform federation when your identity provider serves no discovery document at all, or when discovery is internal but the JWKS is publicly reachable.